The university's organization controls what is available inside a Claude for Education account. It determines which Claude services and features each user can access, and it may choose to limit certain functionality. What a person can use on Claude for Education, Anthropic's commercial product for university partnerships, therefore depends on the choices their organization has made.